**Calendar and chat connections for HR work**

Google Calendar and Slack both come as included MCP servers with the `human-resources` plugin from Anthropic's knowledge-work-plugins repository. A team that uses Microsoft products has a listed alternative to each: Microsoft 365 in place of Google Calendar, and Microsoft Teams in place of Slack. In the plugin's files, the first pair belongs to the category written `~~calendar` and the second pair to the category written `~~chat`.